**Checking whether your app depends on reading advice**

Before a model migration in Claude Managed Agents (beta), ask whether your application logs, shows, or parses the guidance that the agent gets from a second model. That text isn't always available to the client. For certain consulted models, the agent itself reads all of it and the client is handed a placeholder instead. Upgrading just the main model can lead there too, since the new model might pair only with such a model. The consulted model is the agent's advisor, so study how advisor consultations work ahead of changing either model.